**Q: Putting together an onboarding doc for our team. What are all the ways to install `ant`, the Claude CLI, and who can use each?**

List three. The install script works on macOS, Linux, and Windows Subsystem for Linux (WSL):

```bash
curl -fsSL https://platform.claude.com/install/ant.sh | sh
```

Homebrew is an option on macOS:

```bash
brew install anthropics/tap/ant
```

Building from source uses `go install` and requires Go 1.26.11 or later:

```bash
go install github.com/anthropics/anthropic-cli/v2/cmd/ant@latest
```

Note for the Go route that the binary lands in `$(go env GOPATH)/bin`, which has to be on `PATH`. Whichever route a teammate takes, the next step for calling the Claude API from their own computer is `ant auth login`.